# Threat model: an echoing tool and the controls around it

Consider an agent on Claude Managed Agents (beta) with `web_fetch`, `bash` and a custom tool named `save_note`, which your application runs and which returns the note text as confirmation.

**The weakness.** `web_fetch` opens only URLs that have already appeared in the session from accepted sources. Claude's own output is not accepted, but the result of a directly called custom tool is, unless marked `is_error: true`. That holds even when Claude wrote the text and the tool just repeated it. In a multiagent session, a URL from another agent counts only if it reached that agent through an accepted source, and an echoed direct-call result qualifies. With async tools, where Claude calls custom tools from scripts, the URL can count after two steps: Claude reads that the script has ended, then writes the whole URL in a message or a later script.

| Control | What it covers | What remains |
| --- | --- | --- |
| URL appearance rule | Lowers the chance that injected text builds a URL carrying private data | Custom tool results, end-user text, search results and fetched pages can add URLs |
| `allowed_domains` on `web_fetch` | Limits the sites that the tool can fetch | It does not limit `bash` |
| `auto` policy on `web_fetch` | The server evaluates each fetch, since a URL can carry data to its site | Text in earlier tool results can influence that evaluation |
| Limited networking | Limits the environment's network, which the domain list leaves open to `bash` | Code can still reach allowed hosts |

Alongside limited networking, `auto` should be paired with a narrowly permissioned key, a budget and an alert on idle sessions.